Where is the JSON? A fitness studio's scheduling tool sends class-swap requests to Claude Opus 5.6 (`Model.ClaudeOpus5_6`) from C#, and the developer is looking at `response.Content`, which is a list of blocks. The request uses structured outputs with a raw JSON schema, meaning a schema written as plain data in `OutputConfig`. The Claude API places the resulting JSON in a text content block, so the Claude C# SDK code has two steps. First, unwrap each block's `Value`, keep the `TextBlock` entries and take the first. Second, parse that block's `Text` with `JsonSerializer.Deserialize<JsonElement>`. Here `response` is the result of `await client.Messages.Create(...)`:

```csharp
if (response.Content.Select(block => block.Value).OfType<TextBlock>().FirstOrDefault() is { } textBlock)
{
    var swap = JsonSerializer.Deserialize<JsonElement>(textBlock.Text);
    Console.WriteLine(swap);
}
```

The `is { } textBlock` pattern skips the parsing when no text block was found. The file needs `using System.Text.Json;` and `using Anthropic.Models.Messages;`.